# Four wrong assumptions in Managed Agents client code

Each claim below concerns events of Claude Managed Agents sessions (beta, Claude API), as returned by List Events (`GET /v1/sessions/{session_id}/events`). Each is incorrect.

**"Any session accepts `user.tool_result`."** This client-sent event supplies the result of running an agent-toolset tool, and it is valid only on `self_hosted` environments. Those are the environments in which the client, and not the server, executes sandbox-routed tools. A client whose session runs on another kind of environment has no valid use for it.

**"Seeing an `agent.tool_use` event is enough reason to execute it."** A self-hosted client has two acceptable grounds for running a call. Either the call's `evaluated_permission` is `allow`, or a `user.tool_confirmation` has allowed it. Without one of them, the call should not run.

**"A tool result always contains text."** The `content` field of `user.tool_result` is optional, and when it is present, four block types are possible:

- `BetaManagedAgentsTextBlock`
- `BetaManagedAgentsImageBlock`
- `BetaManagedAgentsDocumentBlock`
- `BetaManagedAgentsSearchResultBlock`

A transcript viewer needs a branch for each one and a path for a result with no content. `is_error` and `session_thread_id` are optional as well, so their presence cannot be assumed.

**"An outcome's rubric always comes back as text, so the file case can be dropped."** The `rubric` on a `user.define_outcome` event, which states how the outcome is graded, is either `BetaManagedAgentsTextRubric` or `BetaManagedAgentsFileRubric`. File rubrics currently get resolved into their text content, which explains why this assumption can pass testing. Clients are still expected to handle both variants, so keep the file branch in the parser.